Two different errors greet a brewery group's developer who wants an ops dashboard to list projects and files. One credential is refused with a 403. He tries another that holds broader permissions and receives a 400. His Claude Console organization has Enterprise Frontier Safeguards (EFS) and is linked under a Claude Enterprise parent organization whose Compliance API is off.

Both results are expected in that state. Compliance API endpoints for users, groups, roles, chats, files, projects and the like all return an error, and the status depends on the key:

- A Console Admin API key (`sk-ant-admin01-...`) gets the 403, since it cannot carry the scopes those endpoints need.
- A key that does hold the right scopes gets the 400 error "Compliance API not enabled".

For now the dashboard can draw on the Activity Feed, transparency log, Safety Cases and Safety Notices, and flagged-message endpoints, using a credential restricted to his organization.